**Q: Got an agent, an environment and an uploaded file. How do I start an actual run in Claude Managed Agents (Python)?**

Create a session. In Claude Managed Agents, the beta call `client.beta.sessions.create` binds the agent (the reusable model, prompt and tools config) to the environment (the container template), mounts the files you list, and starts a fresh container.

```python
session = client.beta.sessions.create(
    environment_id=env.id,
    agent={"type": "agent", "id": agent.id, "version": agent.version},
    resources=[
        {"type": "file", "file_id": f.id, "mount_path": "calc.py"},
    ],
    title="Get the tests green",
)
```

In this snippet `client` is `Anthropic()`, `env` and `agent` are the objects returned when you created those resources, and `f` is the file object from `client.beta.files.upload`. The two references have different shapes: the environment is a plain ID, while the agent is a dict with `type`, `id` and `version`.